**Other paths on the identity provider's port**

If an identity provider serves more than OAuth endpoints on one host and port, tunneling that address opens all of those paths. Claude can reach them, and so can any process with access to the tunnel's proxy. This follows from how an MCP tunnel route works in Claude Enterprise: it exposes each path on its internal host and port. Where possible, give the authorization server's route a target address that serves the OAuth endpoints and nothing more.